**Q: Two of my workers fired at nearly the same moment on one conversation, and one got `thread_continue_in_flight` from the Claude Messages API. What should the second worker do?**

That HTTP 400 error tells you another request is still continuing from the same `previous_message_id`, the field that names the response a Thread turn picks up from. The Claude Messages API gives the second worker two options. It can wait for the other request to complete and then continue from the `id` of the response that request produced. Or it can replay the full conversation with this setting:

```
thread: {"type": "create"}
```

Reusing the original `previous_message_id` after the wait won't work, because each response in a Thread can be continued only once.